**Optional-field tampering and its one condition**

Optional-field tampering means removing, adding, or changing a field such as `user_profile_id` in an Access Transparency event as served. Against the beta transparency log, read through the Claude Compliance API, such an event fails verification whichever leaf (stored entry) the log holds for it. The guarantee carries a condition: it applies to verifiers that rebuild a leaf version, meaning an entry schema, that includes the field. For `user_profile_id`, that version is `0x02`.